Free Claude accounts come with three forms of support: all help documentation, Fin (Anthropic's AI support bot), and account deletion support in cases where self-serve deletion is unavailable. To use them, log in to Claude.ai, click your initials or name in the lower left corner and select "Get help." The support messenger then lets you search help resources or chat with Fin.